Unstructured Transform, a document-processing plugin in the Claude marketplace, accepts a wide range of input files. According to its listing, these include PDF, Word, PowerPoint, Excel, HTML, email, scanned images and about 70 other formats. The listing names four output forms: Markdown, element-level JSON, HTML and plain text. It describes the returned content as something that an agent can act on immediately.